**Agent made, environment made. What's the Rust call that gets a Claude Managed Agents session going, and where's its ID?**

Pass a `SessionCreateParams` value to `client.beta().sessions().create(...)` and await it. The result is the session, and its identifier is the `id` field.

```rust
use anthropic::types::beta::sessions::SessionCreateParams;

let params = SessionCreateParams::builder()
    .agent(&agent_id)
    .environment_id(&environment_id)
    .build();
let session = client.beta().sessions().create(params).await?;
println!("{}", session.id);
```

Hold on to `session.id`, because streaming events, sending events and the session's trace URL all use it. Managed Agents methods in the Anthropic Rust SDK sit under `client.beta()` and add their beta header themselves. Among the cloud platform clients, only `platforms::aws` and `platforms::google_cloud` have them.